To set the model and effort level for both chat and the tasks they start, users of Claude Duet go to Settings and make their selection there. That scope comes from the Claude changelog entry that Anthropic published on December 21, 2026. Team plan members can make the selection only if their organization's settings permit it, while Pro, Max, and Ultra plans include it.